**Forcing a Terraform configuration to use one Anthropic credential**

*My teammates have all sorts of Anthropic variables in their shells. Can a configuration always use one named login, whatever the environment holds?*

Yes. Set the `profile` argument in the Anthropic Terraform provider block. On the Claude API, this pins the block to that profile, and the block ignores every other credential in the environment, including `ANTHROPIC_API_KEY` and `ANTHROPIC_AUTH_TOKEN`. Without `profile`, either of those variables would win over a profile with no warning.

This aliased block always uses the profile created by `ant auth login --profile admin --scope org:admin`:

```hcl
provider "anthropic" {
  alias           = "admin"
  organization_id = var.organization_id
  profile         = "admin"
}
```